**Q: I'm fairly new to this. I edited a settings file to turn on the sandbox, and now my Code session in Claude Desktop won't start at all. There's a notice about a file. Did I break the app?**

The app is fine, and the problem is probably a small error in your settings. Claude Desktop v20.24353.0, released on 2027-01-05, changed Code sessions to not start when a settings file that turns the sandbox on has a mistake that could hide the sandbox's limits. A missing comma is one example of such a mistake.

Read the notice, because it names the file at fault. Open that file, look over what you edited for errors like a dropped comma, and correct it.